While drafting a board update in Claude, a startup's chief of staff keeps leaving the conversation to look up ownership figures in another application, then returning to paste them in. The back and forth breaks his concentration. His company keeps its records in Carta, and the Carta integration on the Claude marketplace addresses this problem.

Carta's listing says the integration brings cap table and investor data directly into an AI workflow. A cap table is the record of who owns a company's equity. With the integration added through the listing's "Add to Claude" button, he can ask questions, run scenarios and uncover insights "without context switching," which means without jumping between tools. The listing also makes a claim about how the data is handled: "your Carta data remains secure and integrated."